# Worked example: taking APEXLEAF through intake and search

The `/clearance` skill of the ip-legal plugin, in Anthropic's claude-for-legal repository, gives this sample invocation for a first-pass trademark triage:

```
/ip-legal:clearance "APEXLEAF for an outdoor apparel line, planned launch US + EU"
```

**Intake.** The skill gathers five items in a single batch. This command already speaks to the goods (outdoor apparel) and the jurisdictions (US and EU); had none been named, the `Registered in` entry of the user's practice profile would be the default. The spelling is given, but stylization and whether APEXLEAF is a word mark, logo or both remain open. So do the Nice classes, which Claude would suggest and confirm before searching if the user does not know them, and the mark's appearance in use: taglines, adjacent product names, trade dress, design elements.

Compare a user who describes the goods only as "AI tool." Claude would push once for the actual thing a customer sees, whether a consumer mobile app, enterprise API, physical product or service, since the classes depend on it.

**Knockout questions.** Two of the intrinsic tests follow directly from the goods. Is the term the category itself, like "Soap" for soap? That would be generic. Does it directly describe a feature, function, quality or ingredient, so that a consumer grasps what the product does without imagination? That would be descriptive.

**Search.** Claude reads `## Available integrations` in the profile. With Solve Intelligence, Descrybe or another MCP exposing TM-registry search, it runs a preliminary search over the relevant classes and jurisdictions, noting the date, registries, classes, exact-match versus fuzzy, and whether designs were covered. With CourtListener, it checks case law and TTAB decisions for reported disputes over the mark or a close variant. Each result is attributed to its origin.